**When not to hold a `wait` call (Claude Messages API)**

Holding a `wait` call, in async tools, means leaving it unanswered for a while. Two situations rule it out. If no call is running, no result can arrive, so there is nothing to wait for. If the same response also calls another tool, holding would delay that tool's first result, because one message answers every call of a response. A server tool call or an MCP connector call with no result counts as another tool call here.